**I'm writing one base struct for platform events from the Claude Compliance API. Which fields are shared, and can I count on a workspace ID?**

Platform activities from `GET /v1/compliance/activities`, such as `platform_agent_updated`, `platform_api_key_created` and `platform_billing_upgraded_to_prepaid`, each carry an `actor`. It is a union: an APIActor, a UserActor, an UnauthenticatedUserActor or one of 9 more actor types. They also share four optional fields, `id`, `created_at`, `organization_id` and `organization_uuid`, and the two organization fields can be null.

A workspace ID is not universal. The agent and agent-session activities have an optional, nullable top-level `workspace_id`. `platform_api_key_created` instead gives the workspace ID inside `scope` when the key belongs to a workspace, and `platform_billing_upgraded_to_prepaid` lists no workspace field.